On Monday morning, Ahmed added `OnlineMeetingTranscript.Read.All` to the `scope` field of his publishing company's local Microsoft 365 connector for Claude Desktop, planning to ask for approval later. He assumed that the other permissions would still be issued in the meantime. Microsoft Entra instead answered the token request with `AADSTS65001`.

The order of steps caused the error. Four kinds of scope need admin consent in Microsoft Entra before they are listed in `scope`: `ChannelMessage.Read.All`, `OnlineMeetingTranscript.Read.All`, `User.Read.All`, and any OneNote scope. While the connector requests one of them without consent, Microsoft Entra refuses the whole token request and does not simply leave that scope out. For these scopes, Ahmed needs admin consent granted first and should list the scope in the connector's `managedMcpServers` entry afterward.